**Q: What's the risk in analyzing only our active users?**

The risk is survivorship bias. As the statistical-analysis skill in Anthropic's Data Analyst plugin describes it, you can only analyze entities that "survived" to be in your dataset. Analyzing active users ignores those who churned, meaning those who left, and analyzing successful companies likewise ignores those that failed. The skill lists this among the reasons to be cautious about statistical claims, and it tells Claude to always ask one question: "Who is missing from this dataset, and would their inclusion change the conclusion?" For an active-user analysis, the missing group is the churned users.